Suppose you asked your agent for a slide deck or a dashboard and want to see the completed result. In Claude Duet (research preview), finished work of this kind, which also includes research briefs and financial models, is collected in one of the tabs at the bottom of the phone app's screen. That tab is called Make, and it sits alongside Chat and Tasks.